Six headings structure a finished capacity plan in Anthropic's Operations plugin, placed beneath a header that states the team or project, the date range and how many people are on the team:

```markdown
### Current Utilization
### Capacity Summary
### Upcoming Demand
### Bottlenecks
### Recommendations
### Scenarios
```

This layout is the output template of the `/capacity-plan` skill in the knowledge-work-plugins repository.